**Which hosts to allow for a Google service account credential in Claude Tag**

*I want Claude to read from Cloud Storage. Presumably I must allow the host where Google issues tokens as well, or the login step fails?*

That host doesn't have to be on the list. With a `gcp_service_account_key` credential in the Claude Tag API (beta, Claude Enterprise only), Claude Tag obtains the access token from Google and attaches it to the request Claude makes.

What belongs in `allowed_hosts`, the list of hosts that receive the credential, is each Google API host that Claude calls. For Cloud Storage, the Python argument is:

```python
allowed_hosts=["storage.googleapis.com"]
```

If Claude will call additional Google APIs with the same credential, add their hosts to that list.